`/brand-voice:discover-brand` is the Brand Discovery command of Tribe AI's Brand Voice plugin for Claude Cowork. It searches connected platforms such as Notion, Confluence, Google Drive, Gong and Slack for style guides, pitch decks, email templates, transcripts and design systems. From these it distills the strongest brand signals into a single, current source of truth, which the README says is grounded in how the company's best people actually communicate. The command works alone or with a company name after it:

```
/brand-voice:discover-brand
/brand-voice:discover-brand Acme Corp
```